The owner of a beekeeping-supplies shop wants expiry reminders on the team calendar but does not know which dates to enter. Her ordering assistant uses MCP tunnels on Claude Platform (research preview), and the tunnel's setup component, the `setup` binary in the `mcp-proxy` image, generated the certificates.

Two lifetimes matter, and they are far apart:

| Certificate | Key | Validity |
| --- | --- | --- |
| CA | ECDSA P-256 | 5 years |
| Server certificate | RSA 4096-bit | 90 days |

The server certificate is the one that the tunnel proxy presents during inner TLS. It carries a wildcard Subject Alternative Name (SAN), and a wildcard of the form `*.<tunnel-domain>` covers all routes. The 90-day date comes up first and most often. `setup renew-cert` issues a new server certificate signed by the stored CA and makes no API calls.